`cse_` is the ID prefix of remote sessions in the Compliance API for Claude Enterprise, and those sessions report a `product_surface` (the field that identifies the product) of `cowork_remote`, `claude_tag`, or `claude_projects`. `clls_` marks local sessions, which run on users' machines; their `product_surface` is `cowork`, `claude_code`, `claude_science`, `claude_in_chrome`, or a value beginning with `office_agents`. Coverage is stable for Cowork, Claude Code, and Claude for Microsoft 365 and in beta for the other products. Treat local session IDs as opaque strings, since the format might change without notice.